The choice of architecture stays with the user, but Claude is instructed to prepare it with four things: a short summary of every approach, a comparison of trade-offs, a reasoned recommendation and the concrete differences in implementation. The recommendation weighs whether the task is a small fix or a large feature, along with urgency, complexity and team context. This happens after the code-architect agents report their designs in Phase 4 of the `/feature-dev` command, part of the Feature Development Plugin in anthropics/claude-plugins-official on GitHub.